`ListComplianceActivities` is an IAM action on Claude Platform on AWS. It authorized the Activity Feed of the Compliance API when that feed became available on the platform on June 9, 2026. The request it covers is the following one, which serves the Activity Feed:

```
GET /v1/compliance/activities
```